**Q: If Anthropic's employment-legal plugin writes a termination memo with citations, I can treat that as the legal conclusion and move on, right?**

No. The README for the Employment Counsel Plugin (`employment-legal`, in the anthropics/claude-for-legal repository) says: "Every output is a draft for attorney review — cited, flagged, and gated — not a legal conclusion."

It splits the work between the plugin and the lawyer. The plugin reads the documents, applies your playbook, finds the issues and drafts the memo. A lawyer then reviews the draft, verifies it and decides. A memo that arrives with citations is still at the draft stage, and the decision remains with the attorney.